Advisor gating, the decision about when a cheaper Claude executor consults a frontier model, works well only with a cheap signal for which cases are hard. Asking the executor to spot those cases itself demands the very judgment it is missing. Benchmarking comes before building: sweep effort and price the stronger model alone. On Anthropic's coding benchmark, the flagship pairing landed about on the executor model's own effort curve, so the advisor bought roughly what more effort did.